A startup's chief technology officer has a long list of AI features and a small team. She needs a rule for deciding which ones to take ready-made and which to develop herself.

Box arrived at such a rule while adding document creation to the Box Agent, its AI agent, with Anthropic's Skills API. According to Anthropic's Box case study, the principle that emerged was to use pre-built skills where the expertise is general and already trained in, and to build your own where the knowledge is yours. Box applied the first half by using Anthropic's skills for PowerPoint, Excel, Word and PDF. Darryl Sladden, Staff Product Manager for AI at Box, said: "The trajectory of AI is really what we're betting on for this." He added: "Our advice is to look at each capability not only how it is now, but how it will be in six months."